# Runbook: a Claude agent on message threads stops with a schema failure

This runbook is for on-call engineers whose agent uses Claude API message threads together with strict tool use, meaning tools marked `strict: true` so that their inputs follow a JSON schema. It applies to models later than Claude 5.5, which can return `stop_reason: "schema_enforcement_failed"` in the rare case that output doesn't match its schema.

**Recognize it.** The response may list fewer tool calls than expected. The strict call that didn't match is left out, and so is every call after it, though earlier calls can remain. On a message thread, a stream that has already sent part of a strict tool call ends with an `error` event.

**Step 1: throw the response away.** Run none of its tool calls, including the ones that remain, and keep it out of the conversation history.

**Step 2: leave the affected thread.** The failed response can stay in the thread. Start a new thread that doesn't include it.

**Step 3: resend from application code.** On a message thread, send the request in a new create request. The request itself is valid, so the second attempt can succeed. Server tools might already have run during the first attempt, and they can run again during the second.

**Step 4: after a second failure, compare prompt and schema.** Confirm that both ask for the same keys and the same values.

**Step 5: escalate instead of dropping.** If prompt and schema agree, log the request or hand it to a person. More attempts might not help when the input lacks a value that the schema requires, or when the input is a case that the schema can't express.